"Authorizing for" is the text on the browser page, during sign-in from the Claude for Microsoft 365 add-in, that names the organization the member is about to authorize. For an organization managed from the Enterprise Admin Console, the member selects "Authorize" only once that text shows the right organization's name. If it shows anything else, they select "Switch organization", pick the correct one, and then authorize. When switching isn't possible, they select "Decline", log out of claude.ai in that browser, and repeat the login with their work Claude account.